`granular-scopes.md` is a reference file in the OAuth skill of the Zoom plugin, a partner-built Claude plugin in Anthropic's knowledge-work-plugins repository. It pairs each Zoom API endpoint with its granular OAuth scopes. A granular scope follows the pattern `product:action:resource` and may carry a final `:admin` or `:master` suffix. For example, `zra:read:deal` and `zra:read:deal:admin` are both listed for Get deal information. The `zra:` prefix marks scopes that belong to Zoom Revenue Accelerator.